Turning off Anthropic Human Review under Enterprise Frontier Safeguards, currently in beta, involves getting approval from Anthropic. You can run into this while attaching customer-owned storage (External Storage) to a workspace with the Admin API. The attach request has more than one approval-related error: `grant_required` concerns whether the workspace is approved to use External Storage, while the one tied to the Anthropic Human Review approval is `approval_required`.